The founder of a kitchen-gadget company is angry about one event: a former employee launched a near-copy of her product, and it carries her logo. She wants a single answer. The `infringement-triage` skill in the ip-legal plugin of Anthropic's claude-for-legal repository treats it as several questions, noting that the same facts can implicate multiple intellectual property rights.

The skill's own illustration matches her case. A competitor's use of the logo points to trademark. The near-copy of the product points to a possible patent issue, copyright on the packaging and possible trade dress. The launch by a former employee points to trade secret.

When more than one right is in play, Claude is told to run the triage for each one separately: "Don't mash them together." The stated reason is that each right has different factors, different jurisdictional rules and different remedies.